**How can my client tell that a Claude stream is really over? I've been closing it once a `content_block_stop` shows up.**

That's too early. `content_block_stop` ends one content block, and a Claude Messages API stream has more to send after it. The event that ends the whole stream is the single, final `message_stop`. The full order is:

1. `message_start`, holding a `Message` object whose `content` is empty.
2. The content blocks, each with its own start, delta and stop events.
3. One or more `message_delta` events, which report top-level changes to the final `Message`.
4. `message_stop`.

A client that quits at the first `content_block_stop` misses any later blocks and every `message_delta`.